**Q: I've practiced for years and have seen plenty of general legal research products. Is Jus Mundi's Claude offering another all-purpose one?**

Jus Mundi positions it more narrowly than that. In its Claude marketplace listing for Jus AI by Jus Mundi (Light Mode), the company calls itself "the only platform purpose-built for international arbitration". That is Jus Mundi's own description of its place in the market. The company ties two benefits to this specialization: users can find the right precedents faster, and they can build stronger legal strategies. The listing's tagline, "AI-powered global arbitration intelligence", names the same field, so the pitch is directed at arbitration practitioners.